A person who isn't an organization owner, but who can save a particular Claude Tag setting on a channel, keeps that ability if the setting lies beyond what the Claude Tag API manages. An organization owner can change such a setting too. Claude Tag read-only mode lists this as an allowed change in claude.ai and Slack while the mode is on. The Claude Tag API is a beta feature for Claude Enterprise organizations only.